**Where a custom `host.name` appears in Claude Code telemetry**

`host.name`, when set through `OTEL_RESOURCE_ATTRIBUTES` in a remote machine's managed settings file, is sent by two kinds of session on that machine: Claude Desktop SSH sessions and the Claude Code CLI. The attribute arrives in the OpenTelemetry resource block. By default it is also on metric datapoints and events, and setting `OTEL_METRICS_INCLUDE_RESOURCE_ATTRIBUTES=false` sends custom attributes in the resource block only.